# Worked example: assessing a change with the Operations plugin

This hypothetical case shows how the change-request skill in Anthropic's Operations plugin (`anthropics/knowledge-work-plugins`) shapes a request. An operations lead types:

```
/change-request move the billing team to a new invoicing tool
```

**Assess.** The first stage of the skill's framework poses four questions: what is changing, who is affected, how significant the change is (Low, Medium or High), and what resistance to expect. Here the invoicing tool is changing. For the affected group, the skill's tips rule out "Everyone" and favor wording such as "200 users in the billing team". Suppose the lead rates significance Medium and expects reluctance to leave a familiar tool.

**Justify and rate.** Business Justification explains the need. Of the template's sample reasons (cost savings, compliance, efficiency, risk reduction), the lead picks efficiency. Impact Analysis then rates Users, Systems, Processes and Cost as High, Med, Low or None, with details for each. Risk Assessment gives every risk a likelihood, an impact (both H/M/L) and a mitigation, as in this illustrative row:

```markdown
| Risk | Likelihood | Impact | Mitigation |
|---|---|---|---|
| Invoices delayed during the switch | M | H | Train the team beforehand |
```

**Plan the reversal.** The skill calls for a rollback plan even if the lead is confident. The plan reverses the change step by step and has three parts, filled in here with example content:

- Trigger (when to roll back): invoices cannot be issued from the new tool.
- Steps (how to roll back): return the team to the previous tool.
- Verification (how to confirm it worked): a test invoice goes out successfully.